**Polling with `data_controls.retrieve` (Python SDK)**

`client.beta.organization.providers.google.projects.data_controls.retrieve` takes the number of the Google Cloud project that calls Claude and shows how Anthropic's check of the saved buckets and keys is going:

```python
project_number = "123456789012"

client = anthropic.Anthropic()

controls = client.beta.organization.providers.google.projects.data_controls.retrieve(
    project_number
)

print(controls)
```

The check usually takes about half an hour. Repeat the call until every bucket and key reports `active`, and only then turn on Enterprise Frontier Safeguards (EFS, beta). When a check fails, correct the item the response names and save the settings a second time.